**`BedrockBackend`, `Bedrock\Client` and the other `bedrock-runtime` names**

`BedrockBackend` in Java and `Bedrock\Client` in PHP are language-specific names for `AnthropicBedrock`, the SDK client for Claude on Amazon Bedrock (`bedrock-runtime`). It comes from the same SDK package for Amazon Bedrock as the `bedrock-mantle` client.

| Language | Name |
|---|---|
| C# | `AnthropicBedrockClient` |
| Go | `bedrock.WithLoadDefaultConfig()` |
| Java | `BedrockBackend` |
| PHP | `Bedrock\Client` |
| Ruby | `Anthropic::BedrockClient` |
| Rust | `bedrock::Client` |